**Q: With `prefix_mismatch_behavior` set to `"error"` on Claude Fable 5.2, do I get partial output to salvage when a replayed thinking block is stale?**

No. The Messages API rejects the request with a 400 before any output. The setting needs the beta header `thinking-binding-controls-2026-08-01`, and the message begins like this:

```text
messages.7.content.0: Invalid `signature` in `thinking` block. The block is bound to a different conversation. Remove the block, or set `thinking.block_binding.prefix_mismatch_behavior` to "drop_block".
```

Preserved thinking binds each block to the system prompt, tools and messages before it, and this block no longer matches what you sent. Retrying the same body fails the same way, so the request has to change. The message offers two routes: remove the block, or switch to `"drop_block"`, which loses the reasoning after the edit point instead of failing.